**Side effects of input-token levers**

Input-token levers on the Claude API come in three forms: trimming, deferring with tool search or skills, and narrower data access. Each can have a cost that offsets its gain. A lever may add a call, or add tokens in another place, and the model may spend turns fetching material that it previously read inline. Whether a given lever pays off is therefore a question for the eval, which decides which ones are kept.